# Choosing the Right Zoom Recording Event

An integration that works with Zoom recordings has to decide which webhook events to act on. The webhooks reference in the Zoom plugin, a partner-built Claude plugin in anthropics/knowledge-work-plugins, lists seven recording events. Like the other Zoom event names in that reference, such as `meeting.started` or `user.created`, they follow a `resource.action` pattern, and here the resource is always `recording`.

**Does the integration download recordings?** The event to act on is `recording.completed`, which the reference describes as "Recording ready for download". None of the other six descriptions mentions downloading, so `recording.stopped` is not the signal that a file can be fetched.

**Does it show whether recording is under way?** Four events describe the state of the recording itself. `recording.started` and `recording.stopped` mark the beginning and the end, while `recording.paused` and `recording.resumed` mark an interruption and the return from it.

**Does it track recordings that people discard?** Removal has two separate events. `recording.trashed` reports that a recording was moved to the trash. `recording.deleted` reports that it was permanently deleted. An integration that keeps a list of recordings can label these two states differently.

| Goal | Events |
|---|---|
| Fetch the file | `recording.completed` |
| Follow the recording's state | `recording.started`, `recording.stopped`, `recording.paused`, `recording.resumed` |
| Notice a move to the trash | `recording.trashed` |
| Notice permanent deletion | `recording.deleted` |

An integration with more than one of these goals combines the rows, and one with all of them handles the full set of seven.